**Worked example: finishing AI Fluency for educators and sharing the result**

Dana teaches history and has reached the end of AI Fluency for educators, a Claude Academy course. One item remains, the final course quiz. She would also like to show a colleague that she completed the course.

**Deciding what to review.** Dana organizes her notes around what the quiz tests. Its questions revisit the 4D Framework from the course, so she rereads her notes on the framework first. She then takes the two teaching applications that the quiz covers and writes a prompt to herself for each:

- How does the 4D Framework apply when I design a course and write its learning objectives?
- What role does the 4D Framework have when I use AI to develop assessments and learning materials?

She answers both with her own history course in mind, then opens the quiz.

**After passing.** Dana passes, and a completion badge for AI Fluency for educators is added to her account. She can do two things with the badge there: view it, and share a verifiable link to it.

**Showing her colleague.** Dana sends her colleague the verifiable link. The order of events is the part to remember: the course ends with the quiz, passing the quiz puts the badge in the learner's account, and the account is where the badge can be seen and its link shared.